# Decision guide: delete, keep or revoke?

Workload authorization grants (beta) in self-hosted Claude Managed Agents use a `wag` vault credential to get each agent an OAuth token for an MCP server. What you should remove depends on your goal.

| Situation | Action |
|---|---|
| A `wag` credential replaced an older one | Once the old secret is unused, revoke it where it was issued and delete its credential. |
| An agent must lose access | Keep the `wag` credential and vault; begin by removing the MCP entries and toolsets from the agent and its listed subagents. |
| The key that signs grants leaked | Follow the issuer's leak rules at once, then have every authorization server revoke the agents' tokens. |

**Superseded credential.** Choose deletion over archiving, because archiving can leave the secret in storage.

**Stopping an agent.** Here deletion is the wrong move. If the `wag` credential or its vault is deleted or archived, sessions already running keep calling the MCP server, using some other credential or no credential. Removing the entries makes new calls fail, and the procedure continues with refusal and revocation at the authorization server, a restart of your servers, and revocation of other credentials for that MCP server. Three gaps remain:

- A call that started before the removal may still finish.
- Putting the entry back before all servers have restarted revives a held token.
- The author retains the use of other allowed agents.

**Leaked key.** Authorization servers are among the receivers that the leak rules cover. Even after revocation, tokens already issued can function until they expire.